**Worked Example: A Safety Assessment Committee Reviews a Drug Program**

Suppose a sponsor is running three trials of one investigational drug and has a safety assessment committee, the sponsor-chosen group that reviews safety information for Investigational New Drug (IND) safety reporting. The steps below apply the FDA Draft Guidance for Industry "Safety Assessment for IND Safety Reporting," as quoted in the NIH/FDA Phase 2 and 3 protocol template of the clinical-trial-protocol skill in Anthropic's anthropics/healthcare repository. The program itself is hypothetical.

1. **Look across all three trials.** The guidance says the committee should evaluate cumulative serious adverse events from all trials in the development program, at appropriate intervals. A review limited to one of the three trials would fall short of that description.

2. **Bring in evidence from outside the trials.** If an epidemiological study, an animal study or an in vitro test has produced an important safety finding, the committee should evaluate it too. These are the guidance's own examples of other available information that bears on the drug's evolving safety profile.

3. **Compare groups when needed.** Should a question arise about how often an event occurs, the committee can carry out an unblinded comparison of event rates in the investigational and control groups. The guidance calls for such comparisons as needed, so that the sponsor may meet its obligations under § 312.32(b) and (c).

4. **Consider changes to the study.** The findings may raise the question of whether the conduct of a trial should be revised, for instance by altering eligibility criteria or revising informed consent. The guidance says the committee can participate in that decision, possibly alongside other parties such as a steering committee or a data monitoring committee (DMC).